OpenAPI-generated servers could bloat Claude Code's context, and version 2.1.84 (March 26, 2026) responded with a size limit of 2KB. Authors of Model Context Protocol (MCP) servers should know which text that limit touched: it applied to the descriptions of MCP tools and to the instructions an MCP server provides.